JSON Schema sets the boundary for the keywords that Claude Opus 5.6 and Claude Sonnet 5.6 allow in a structured-output schema or a strict-tool schema. A keyword from outside JSON Schema, `nullable` for instance, makes the Claude API return a 400. A second setting to review on these two models is `speed: "fast"`. It also returns a 400, except where Anthropic's Fast Mode page lists it for the platform in use.